Keeping data assets organized and monitored is easier when a researcher can see what a project holds and how it is nested. An authorized user can ask Claude to lay out the folders, files, tables and datasets inside a Synapse project, such as requesting an explanation of the contents of the public AACR Project GENIE project. Claude gets this hierarchy through the Synapse.org connector.